Between editing `values.yaml` and installing, an operator deploying an MCP tunnel (a Claude Platform research preview) reviews the manifests that the Anthropic Helm chart produces, following the organization's own vetting practices. Someone who provisions credentials by hand and someone who uses programmatic access run the identical render step. That step is `helm template`, redirected to a file:

```bash
helm template mcp-tunnel \
  oci://us-docker.pkg.dev/anthropic-public-registry/charts/mcp-tunnel \
  --version 2.1.0 \
  -n mcp-tunnel \
  -f values.yaml > rendered.yaml
```